A training company is producing a flashcard deck for developers who are learning Claude Platform. The author has a card about agents that pause to reason after each tool returns, and the back of the card still lacks a line on HIPAA status and the endpoint involved.

The card's topic is interleaved thinking, meaning thinking that happens between tool calls. On the Messages API it is on by default as part of adaptive thinking for models such as Claude Opus 5.6. Claude Opus 4.5 and Claude Haiku 4.5 need the deprecated extended thinking and the beta.

For the missing line, interleaved thinking is eligible for HIPAA readiness, and the applicable endpoint is `/v1/messages`. The author writes zero data retention as a separate line, because that status is also Eligible but comes with the note that restrictions apply to Covered Models.